Meaning, quality, and readability are three things an editor might check when reviewing a draft from a supported Claude model. All three are untouched by the mark that such a draft carries: what the text says, how good it is and how easily it reads do not shift because of it. That mark, applied on supported Claude models and platforms, is Anthropic's text watermark.